# How to set up, test and lint the Anthropic SDK for TypeScript repository

The Anthropic SDK for TypeScript is published on npm as `@anthropic-ai/sdk` and developed in the GitHub repository anthropics/anthropic-sdk-typescript. These steps take a fresh clone to the point where the tests and the linter can run.

**Step 1: Use pnpm.** The repository's package manager is `pnpm`. Other package managers may work, but they are not officially supported for development.

**Step 2: Install and build.** Two commands prepare the repository, in this order:

```sh
$ pnpm install
$ pnpm build
```

Together they install all the required dependencies and build the output files into the `dist/` directory.

**Step 3: Start the mock server.** Most tests need a mock server set up against the OpenAPI spec. The contributing guide links to steady (github.com/dgellow/steady) for this server, and a script in the repository starts it:

```sh
$ ./scripts/mock
```

**Step 4: Run the tests.** With the mock server in place, the test suite runs through pnpm:

```sh
$ pnpm run test
```

**Step 5: Check and fix style.** Code in the repository is formatted with two tools, prettier and eslint. The first command below lints the code. The second formats it and fixes all lint issues automatically.

```sh
$ pnpm lint
$ pnpm fix
```